The `/customer-research` skill in Anthropic's customer-support plugin lists five knowledge base hygiene practices for a team's documented research. Date-stamp all entries. Flag entries that reference specific product versions or features. Review and update entries quarterly. Archive entries that are no longer relevant. Tag entries for searchability, by topic, product area and customer segment.